**`messages` without the turn's blocks: the other model starts again**

In a Resumable Messages retry on another model after a refusal (Claude API beta, header `resumption-2026-10-08`), `messages` can leave out all the complete blocks of the refused turn. The other model then starts the turn again, and server tools can run again. The same happens if no block completed before the refusal. Discard the turn's blocks, and send the `container` field the way the first request of the turn sent it.